# Specification: a startup check for the model setting in a `bedrock-mantle` service

**Goal.** Our service reads a Claude model ID from configuration and sends it to Claude in Amazon Bedrock, the Messages API on the `bedrock-mantle` endpoint. The check sorts the configured value into one of five outcomes before any traffic is served.

**Rule 1: reject a value without the provider prefix.** Model IDs on this endpoint start with `anthropic.`, so Claude Opus 4.8 is written `anthropic.claude-opus-4-8`.

**Rule 2: accept the six Open models.** They are open to all Amazon Bedrock customers:

- `anthropic.claude-fable-5-1` (Claude Fable 5.1)
- `anthropic.claude-fable-5` (Claude Fable 5)
- `anthropic.claude-opus-4-8` (Claude Opus 4.8)
- `anthropic.claude-opus-4-7` (Claude Opus 4.7)
- `anthropic.claude-sonnet-5` (Claude Sonnet 5)
- `anthropic.claude-haiku-4-5` (Claude Haiku 4.5)

**Rule 3: accept with a reminder.** `anthropic.claude-opus-5-5`, `anthropic.claude-sonnet-5-5`, `anthropic.claude-haiku-5-5` and `anthropic.claude-opus-5` (Opus 5.5, Sonnet 5.5, Haiku 5.5 and Opus 5) are served here without the Open label. The log line sends the operator to the Amazon Bedrock model access page in the AWS console, where their criteria are shown.

**Rule 4: accept with a verification notice.** Claude Mythos 5.1 (`anthropic.claude-mythos-5-1`) and Claude Mythos 5 (`anthropic.claude-mythos-5`) have limited availability, and their access status reads "Active (verification required)".

**Rule 5: stop on anything else.** The message suggests looking at `bedrock-runtime`, the separate endpoint for the `InvokeModel` and `Converse` APIs, because some models live only there. Claude Fable 5.2 and Claude Mythos 5.2 are two such models. It also names AWS's "Endpoint availability by models" page, which shows the endpoint that serves each model.